**Q: I've been building with tool use for a while, and my understanding is that Claude normally pauses until each tool call returns. Is that right, and what do async tools change?**

You have it right. Without async tools, Claude waits for the result of every tool call before it continues. Async tools, launched by Anthropic on December 9, 2026 for Claude Opus 4.8 and newer models, add another option: your application can tell Claude that a particular result is coming later. Once Claude has been told that, it can move on to other work instead of pausing, and your application sends the result when it is ready.